Amara's backend team agreed that one reviewer is enough when Claude's review passes and the change is either small or of modest risk. She needs to turn that sentence into something Claude Approvals can evaluate in `.claude/approvals.yml`, which means writing a condition.

A condition is `true`, `false`, or one double-quoted string with a fact's or a classifier's name on the left. A fact comes from the pull request or its repository, as in `"pr/files_changed > 50"`. Classifier forms include `claude/code_review = pass` and `repo/change_risk <= medium`. The operators are `=`, `!=`, `<`, `<=`, `>`, and `>=`. Parts join with `AND` and `OR` in capitals, and mixing the two takes parentheses.

```yaml
# under rules
  - purpose: "Two people, or one for a clean, low-impact change."
    paths: ["api/**"]
    verdict: { claude: comments, seats: 2 }
    override:
      - { if: "claude/code_review = pass AND (pr/diff_lines <= 20 OR repo/change_risk <= medium)", verdict: { claude: comments, seats: 1 } }
```